Verifying that a skill for Claude works, noticing when its quality slips, and sharpening its description were the aims of an Anthropic announcement dated March 3, 2026. Authors of Agent Skills gained help with writing evals, meaning tests of whether Claude does what is expected for a prompt, and with running benchmarks, so that skills keep functioning while the models change. These capabilities arrived as enhancements to skill-creator.